**Worked example: three uneven reads in an estate and tax brief**

Suppose an advisor runs the estate-and-tax-brief skill from Anthropic's Claude for Financial Advisors plugin for a confirmed household. Claude dispatches the data reads as `claude-for-financial-advisors:source-extract` subagents, and three of them come back unevenly. The skill prescribes a response to each.

*The tax look-back from Wealth.com is refused because the concurrent-subagent limit is reached.* Claude does not dispatch it again and does not end the turn without it. It performs the read inline, keeping the same system, tools, schema and window, and the result enters the brief exactly as a returned block would. A dispatch error, a `CANNOT CALL` return or a read that never came back in time would be treated the same way. Before making any call, Claude lists `${CLAUDE_PLUGIN_ROOT}/providers/` and, if a folder there is named for that system, reads all of its files and follows them for the entire read, as the subagent would have.

*The Schwab read had some calls answered and others fail.* Its status is `OK`. The fields it filled are entered as returned and never labeled pending. A field it marked "— not available ([system] returned an error: …)" becomes "— pending [system]" in the brief, with the error shown, because an error reveals nothing about what Schwab holds.

*The Redtail read returns `NOTHING FOUND`.* Redtail was reached and searched, and it has nothing for this household, so no retry follows. The brief uses the template "Nothing found in [system] for [household] — searched [what the read reports it searched]". Claude avoids the placeholder sentence meant for unreachable systems, the pending marker meant for data still to come, and the candidate question meant for a search that found someone else.